**Fallback mechanisms in the Zoom plugin's distributed meeting architecture**

Fallback mechanisms form the fifth core consideration of the distributed meeting architecture in the partner-built Zoom plugin (anthropics/knowledge-work-plugins). Three are listed:

- Retry with exponential backoff plus jitter for retriable failures, given as `429/5xx/network`.
- A circuit breaker around the Zoom API dependency, which stops calls for a while after repeated failures.
- A reconciliation poller, used when webhook delivery is delayed or missed.

Exponential backoff lengthens the wait between attempts, and jitter adds a random amount to that wait.